Sofia's startup runs a Zoom meeting assistant whose connection sometimes drops, and her first fix retried instantly, even after the app had hung up on purpose. The RTMS manual WebSocket example in the Zoom plugin (anthropics/knowledge-work-plugins) uses exponential backoff, meaning each retry waits longer than the last. The delay starts at 1000 ms and doubles after each close, up to 30000 ms. A close code of 1000 marks an intentional close, so no reconnection follows. The error handler only logs, because the connection will then close and the close handler triggers the reconnection.

```javascript
let retryDelay = 1000;

ws.on('close', (code, reason) => {
  if (code === 1000) return;
  setTimeout(() => {
    reconnect();
  }, retryDelay);
  retryDelay = Math.min(retryDelay * 2, 30000);
});

ws.on('error', (error) => {
  console.error('WebSocket error:', error);
});
```